**Decision guide: what to weigh before adopting Anthropic's new major SDK and CLI versions**

When Anthropic's changelog announced that API version 2026-10-21 was out, it also announced new major versions of the client SDKs (the language libraries for calling the API) and of the ant CLI (the command-line tool). A team planning the upgrade can work through three questions.

**Where are the upgrade steps?** Anthropic points to a migration guide, which walks users through the upgrade.

**Can the breaking changes in the new SDK and CLI releases be avoided by sending a different API version?** No. A breaking change is one that can stop existing code from working as before, and the new major releases carry breaking changes of their own. The changelog introduces them as something that changes "whichever API version you send." A team that installs a new major version takes on those changes even if its requests send an API version other than 2026-10-21.

**Does the license stay the same?** It does not. With these releases, the license of the client SDKs and the ant CLI moved from MIT to Apache 2.0. This change is also independent of the API version being sent, because it comes with the new major release itself. A team that keeps a list of its dependencies' licenses would record Apache 2.0 in place of MIT once it adopts one of these versions.